Agent Approval Check, the GitHub Action in anthropics/claude-code-action that requires human approvals on agent-authored pull requests, is built to fail closed. Any unhandled error makes it exit non-zero, so the required status stays non-success and the PR remains blocked. It applies the same caution to very large pull requests: a PR with more than 100 commits is treated as agent-authored, because the full commit list can't be verified.